**Q: I administer Claude Code for our engineers. How do I make the sandbox reject unlisted hosts outright, and how do I keep control of the list?**

These are two separate keys under `sandbox.network`.

`sandbox.network.strictAllowlist` changes what happens to hosts outside the sandbox's network allowlist: Claude Code denies them instead of prompting. It belongs in user settings (`~/.claude/settings.json`) or managed settings, the ones your organization deploys.

`sandbox.network.allowManagedDomainsOnly` decides who owns the list by locking the network allowlist to managed settings. Only managed settings can carry this key.

Neither one can go in a project's `.claude/settings.json` or in `.claude/settings.local.json`.